**Q: I'm new to Zoom's phone APIs. Once I have a call recording, what can I actually do to it besides listen?**

Three operations in the Zoom Phone API act on an individual call recording, each addressed by its `recordingId`. The endpoint inventory in the partner-built Zoom plugin for Claude lists them like this:

```
DELETE /phone/recordings/{recordingId}          deleteCallRecording
PATCH  /phone/recordings/{recordingId}          UpdateAutoDeleteField
PUT    /phone/recordings/{recordingId}/status   UpdateRecordingStatus
```

DELETE removes the call recording. PATCH on that same path updates the recording's auto delete field. Changing the recording's status uses a different method and a longer path: PUT, with `/status` appended. The names on the right are operation IDs, and their capitalization varies, with `deleteCallRecording` starting in lowercase and the other two in uppercase.